To get a threaded answer from Claude in a Slack direct message shared by several people, two steps are needed. First, include Claude among the people you choose when starting the conversation. Second, write your request with a mention, such as `@Claude draft a rollout checklist for the pricing page change.` Whether you may do this depends on your admin, whose choice of permitted users covers these group DMs along with channels. This is how Claude Tag is used in a group DM.